# Worked example: assessing the impact of MCP SEP-1046

An engineer maintains authorization code for a Model Context Protocol (MCP) deployment and is asked how much work SEP-1046 implied. That proposal, created on 2025-07-23, recommended adding the OAuth client credentials flow for machine-to-machine use. The engineer works through four questions.

**Step 1: Does working code have to change?** No. The proposal added a new flow and left the existing MCP authorization flows as they were, which made it fully backward compatible.

**Step 2: How many variants does the new flow have?** Two. One is JWT (JSON Web Token) Assertions as per RFC 7523, and the other is client secrets via HTTP Basic authentication. SEP-1046 kept the list this short on purpose, to keep interoperability high and SDK complexity low.

**Step 3: Where might the design grow?** On the JWT side. The proposal intentionally preserved extensibility for future profiles and named two: Client ID Metadata for specifying the JWKS (JSON Web Key Set) URI, and WIMSE Headless JWT Authentication for specifying what the JWT contains.

**Step 4: What should the security review read?** The existing OAuth security guidance, which is what SEP-1046 referred to when it covered security implications.

The engineer's summary reads: existing flows untouched, one new flow with two options, two named candidates for later JWT profiles, and OAuth guidance for security. One line is added at the end, noting that SEP-1046 is a Final, historical record and that the current MCP specification and changelog carry the authoritative requirements.